Effort, the setting that governs how thoroughly Claude works on a task, directly affects usage in Claude Chat and Cowork on claude.ai. The usage limit there is counted in tokens, which are small units of processed text. Lower effort consumes fewer tokens, so each task takes less of the limit. Higher effort consumes more tokens, takes more of the limit and makes the answer slower to arrive.